**Bringing remembered preferences to a new Claude setup**

Over a year on claude.ai, Claude learned that Priya, a grant writer, wants British spelling and short paragraphs. Her nonprofit is moving from Claude Enterprise to Claude Desktop on 3P, the desktop app that sends model inference through a third-party provider, and she doesn't want to teach it everything again.

Memory moves by hand, because the history import brings over chats and projects. In claude.ai, Priya asks Claude to write out her memories and copies the text. In Claude Desktop she pastes what she wants to keep into one of two places. Her style preferences suit Global instructions, which are included in every session: she goes to Settings > Cowork and clicks "Edit" next to Global instructions. Notes about a single funder suit that project's instructions, which apply to every session in that project.